# Specification walkthrough: a review search tool that Claude calls from code

A product team wants an agent that searches customer reviews, refines its queries and reports common complaints. Iterative querying and result filtering dominate this job, which makes it a strong match for programmatic tool calling on Claude Platform. The feature, which needs the code execution tool at `code_execution_20260120` or later, lets Claude's script call `search_reviews` from a container. Large results that code can condense are another strong match, as are fan-outs such as looking up 20 records. A tool that must pause for a user's answer between calls is a weak one.

**Output format.** Claude's code deserializes each result, so the tool returns JSON and its description documents the structure in detail:

> Returns a JSON array. Each element has `review_id` (string), `stars` (integer) and `body` (string).

**Size.** Fields that the analysis never uses are dropped, which keeps processing overhead down.

**Where the tokens go.** Individual search results never enter Claude's context. Counting and grouping run in code and use no model tokens, several searches share one execution instead of taking separate model turns, and only the final output reaches the model.

**Untrusted text.** The `body` field is written by members of the public. Tool results arrive in the execution environment as strings, and a string can hold anything, including a code snippet or a shell command. Because this tool relays user input, there is a code injection risk if its output is ever interpreted or run as code. The specification therefore requires validation of each result before use.